An API designer is deciding what an AI agent must write down about a new feature so that its rules, its data and its permissions are all explicit. Datadog's Temper, a kernel that verifies and deploys agent-written specifications, describes each capability with three contracts, according to a July 21, 2026 claude.com article.

The behavior contract lists the states, transitions, preconditions and safety properties that must hold. The data contract lists entity types, their properties and the actions each type supports. It is published in machine-parseable form, so an agent can discover the full API without documentation.

The authorization contract is default-deny with scope-based approval. A denial is recorded as a pending decision, which a human can approve and hot-load into the policy engine.